Opening a new matter, filing an intake request, changing a matter's status and adding a task are all changes that members of an in-house legal team can make without leaving Claude. They become available through the Claude marketplace listing for LawVu, which presents these write actions alongside its search, retrieval and reporting abilities for legal matters and contracts.